# Decision Guide: One Agent, a Roster, or Workflows in Claude Managed Agents

Claude Managed Agents (beta) offers two ways to spread out work: a roster of subagents that a coordinator agent delegates to, and dynamic workflows, in which the agent starts a workflow run over many pieces. The shape of the work determines the choice.

**Does the job look like "look into N things, then summarize"?** Several sources, many files or many records call for a multiagent session in place of a long single-threaded loop. The same applies when a single piece would flood the agent's context with reading. Enable workflows on such an agent too, and state in its `system` prompt when to start a run, since runs handle hundreds of documents better than a roster.

**Does the agent take questions one at a time?** Document Q&A agents, tutoring solvers and support agents should work out each answer themselves. Leave out additional solvers, checkers, voters and auditors that repeat or grade that answer. Each such pass multiplies the cost of every answer, and a strong demand for accuracy does not change the advice.

**Does one of those questions need many sources or files read?** The agent may delegate the reading to copies of itself through a `{"type": "self"}` roster entry. Set `workflows: {"type": "disabled"}` and omit the workflow-run sentence from the `system` prompt. Workflows stay enabled only if the question spans hundreds of documents.

**Did the user ask for a team of helpers or specialists?** That design is a team and keeps workflows on, even if it handles one item at a time. Turning workflows off is reserved for one agent passing a question's reading to its own copies.